One to two weeks was enough, for some opportunities, to get from initial implementation to testing of a new Claude use case at a European bank. That timeline did not apply to every project, only to some. It comes from Anthropic's customer story about N26, in which Lead Product Manager Carolina Tavares says that deployment "was rapid."